"The enterprise guide to securing coding agents" is an article on claude.com dated November 23, 2026. It explains how security and technical leaders can understand and bound risk as they scale Claude Code. Its first two chapters scope the risk, and the next three bound it. The intended readers are organizations on Claude Team and Enterprise plans. The guide adds that the same principles and local controls apply when Claude is reached through a cloud provider such as AWS, Google Cloud, or Microsoft Azure.